Who actually touches the file when claude-opus-5-6 fixes a bug in `primes.py` through the Messages API? The developer's own code does. The model only emits `tool_use` requests that describe the read or edit it wants, and the application performs each one in its own environment and returns the outcome. A tool that runs this way is called client-side, and Claude's text editor tool, which views, creates and edits text files, belongs to that category.